A biology teacher charts colony counts that range from very small to enormous, using a logarithmic axis so that all of them fit. The bar for the smallest sample has vanished, although its count is real.

The graphing skill in the claude-tag-data-viz plugin (GitHub repository anthropics/claude-tag-plugins) lists this as a known gotcha: on a log scale, bars whose value equals the axis minimum get zero height. Its `chartkit` library offers the helper `log_floor(values)`, which gives a lower bound one decade down, a decade being a factor of ten. With that bound as the bottom of the axis, the smallest bar no longer sits exactly at the minimum and has visible height. The skill says its data helpers, this one included, should be used only when they fit.